Choosing how much effort an agent runs at starts with passing `model` as an object instead of a bare model ID. In the Claude Managed Agents beta, the level may be given as an object with a `type` key:

```json
{"id": "claude-opus-5-6", "effort": {"type": "high"}}
```

The shorter string `"high"` works in the same position. Besides `high`, the available levels are `low`, `medium`, `xhigh` and `max`, and all of them are set through the `effort` field.